A billing specialist at a small orthopedic practice spends part of each week checking whether Medicare covers the procedures her doctors order, and she would like to ask Claude those questions against the actual policy records. The CMS Coverage Connector is built for this kind of lookup. It appears in the Claude marketplace under the name "CMS Coverage", with the description "Access the CMS Coverage Database", and its listing has an "Add to Claude" button.

Once added, the connector gives Claude access to Medicare Part B coverage policies from the CMS Coverage Database. Those policies include two kinds of documents: National Coverage Determinations, abbreviated NCDs, and Local Coverage Determinations, abbreviated LCDs. Part B is the scope that the listing states, so her questions about Part B policies are the ones that match what the CMS Coverage Connector offers.